Halfway through an afternoon of small fixes in the terminal, Dmitri wants Claude Code to answer in a different manner without his restating the request in each prompt. A colleague told him there is a one-line command, but Dmitri's installation is older than hers.

The feature is output styles: saved sets of instructions that change Claude's role, tone, and output format. The Claude Code CLI offers two ways to activate one. The direct command takes the style as its argument:

```text
/output-style concise
```

The general form is `/output-style <style>`, and the command requires Claude Code v2.1.269 or later. The other route is to run `/config` and select a style there. If Dmitri's version is older than v2.1.269, `/output-style` is not an option for him, and `/config` is the CLI route to use.